Listing each repository is unnecessary when an organization wants Claude Code to allow all plugin marketplaces on its internal GitLab or GitHub Enterprise server. One regex over the host covers them. An unanchored expression can match any part of a host name, which is why the pattern below begins with `^` and ends with `$`. The entry type is `hostPattern`, placed in the managed `strictKnownMarketplaces` key:

```json
{
  "strictKnownMarketplaces": [
    { "source": "hostPattern", "hostPattern": "^github\\.example\\.com$" }
  ]
}
```